Orders for custom embroidery trickle in, so a merchandise shop wants the Node service behind its pattern-conversion agent to do work only when a run begins.

Claude Managed Agents lets a self-hosted worker be woken by the `session.status_run_started` webhook. In TypeScript, the handler verifies the delivery with `client.beta.webhooks.unwrap(body, {headers})`, acknowledges it, and starts the drain as a detached promise, because a session run outlives the delivery timeout. The drain claims items with the work poller and passes each to `handleItem`:

```typescript
async function drain() {
  for await (const work of client.beta.environments.work.poller({
    environmentId,
    environmentKey,
    blockMs: null,
    reclaimOlderThanMs: 2000,
    drain: true,
    autoStop: false,
  })) {
    await client.beta.environments.work.worker({ workdir }).handleItem({
      workId: work.id,
      environmentId,
      sessionId: work.data.id,
      environmentKey,
      workSecret: work.secret,
    });
  }
}

void drain(); // in the handler, not awaited
```

Setting `blockMs: null` makes polling non-blocking, and `drain: true` stops on an empty queue. The process must stay alive until `drain()` completes.